A freelance consultant, Tomás, is scoping a proposal that touches document editing, file conversion and custom screens. He asks how many separate areas one Claude plugin covers for ONLYOFFICE work, so he can map them to the tasks in his estimate.

The Claude marketplace listing for the ONLYOFFICE Developer Tools plugin shows eight skills under "What's included":

- `apps-embed-sdk`
- `apps-plugin-sdk`
- `apps-ui-kit`
- `doceditor`
- `doceditor-integration`
- `doceditor-plugins`
- `web-builder`
- `web-converter`

The three `apps-` skills cover embedding ONLYOFFICE Apps (formerly DocSpace), writing plugins for it, and building screens with the ONLYOFFICE UI kit. The three `doceditor` skills deal with the Document Editor's API, sample integrations and editor plugins. The last two address the ONLYOFFICE Docs Document Builder API and Conversion API. Tomás can match each task in his proposal to one of these eight.